SCIM is one of three provisioning methods that can be chosen after single sign-on (SSO) is configured for Claude or Claude Console; the others are Invite only and JIT. A provisioning method determines how users are provisioned to the organization. SCIM is available only to Enterprise plan organizations and eligible Console organizations, not to Team plans, and a Console organization merged with a Team plan's parent organization has no access to it. Invite only and JIT are available to Team plan, Enterprise plan and Console organizations alike.